**Limits of the `skills` field: `disable-model-invocation` and missing skills**

The `skills` field in a Claude Code subagent's frontmatter preloads skills at startup, but only from the set of skills Claude itself can invoke. A skill that sets `disable-model-invocation: true` is outside that set and can't be preloaded. The bundled `/verify` skill is one of them, since Claude can't run it on its own. When a listed skill is missing or disabled, for example by your organization's policy, Claude Code skips it and writes a warning to the debug log.